A database row ID, or a version number stored on the underlying record, is the kind of durable source a production MCP server should use when ordering copies of its MCP App widget in Claude. An in-memory variable incremented on each call is suitable for a demo, as in this TypeScript:

```ts
let callSeq = 0;
const seq = ++callSeq;
```

The value being derived in either case is the election key of the supersession pattern, which lets older widget copies disable themselves.